One morning the schedule export is missing at a plant that also has no routing or changeover data, and a line has fallen behind. The general manager skims the report for suggested moves, and a blank space could lead her to think the schedule is fine.

The `daily-production-report` skill in Anthropic's Claude for Manufacturing plugin has a rule for this case. When neither the schedule export nor routing or changeover data is available, it reports the exception with its impact on commitments and no proposed move. It also says the move was not proposed because the schedule data was not available.

The skill's file `reschedule-scope.md` ties this to the plugin's shared file `absent-is-not-zero.md`. The report does not silently omit the proposal, because an omission reads as "nothing needed to move."